Latency, packet loss and similar detailed figures take two setup steps in a Zoom Meeting SDK for Windows app. First, `CreateSettingService(&settingService)` fills a pointer that starts as `nullptr`. Second, `settingService->GetStatisticSettings()` supplies an `IStatisticSettingContext*`. The Zoom plugin's Service Quality Monitoring example guards each step, going on only when the pointer just obtained is not null. The interface created in the first step, from which the statistics context comes, is `ISettingService`.

```cpp
ISettingService* settingService = nullptr;
CreateSettingService(&settingService);
if (settingService) {
    IStatisticSettingContext* statsSettings = settingService->GetStatisticSettings();
    if (statsSettings) {
        // ...
    }
}
```